A volunteer soccer coach has worked out a practice schedule in a Claude chat and wants the other coaches to see it without retyping anything. On claude.ai on the web, she can invite them to the chat by email:

1. Open the chat and click "Share" in the upper right corner. If that button isn't visible, click the arrow next to the chat's title and select "Share session" or "Share chat."
2. Under People with access, enter one or more email addresses.
3. Click "Send."

Several coaches can go into a single invite. If she goes on to invite every parent in the league as well, she may run into the limit on how many people one user can invite in a day. In that case the share dialog shows a message, and she can try again later.